A team that wants tunnel provisioning and certificate renewal automated, with credentials kept as Kubernetes Secrets, should deploy MCP Tunnels (private beta) with Helm, the method recommended for most customers. A team working with one host or a VM can choose Docker Compose instead. Either way, what Anthropic supplies for connecting Claude to private MCP servers is a reference deployment, and fitting it to the organization's security requirements is the customer's job.